A newly appointed head of data strategy must tell her board what an outside AI vendor would contribute and what her own company would bring. She goes looking for an executive who has described that division of labor publicly.

Matt Gorman, Chief AI Officer at Travelers, does so in Anthropic's customer case study "Deepening risk expertise through AI." He says: "Our partnership with Anthropic is important to how we execute on AI at scale. We pair their leading assistants and models with Travelers' proprietary data and expertise to help drive our agenda across the enterprise."

His statement assigns a part to each side. Anthropic supplies the assistants and models, Travelers supplies its proprietary data and its expertise, and Travelers combines the two in pursuit of its enterprise-wide agenda. She quotes Gorman by name and title in her board memo.